# Choosing the right Claude API beta call to change someone's access

An organization's relationship with a member can be changed at several levels through the Claude API beta endpoints. The goal determines the call.

**The person should hold a different organization role.** Use Update User, `POST /v1/organizations/users/{user_id}`, which updates a member's organization role.

**The change concerns one workspace.** Use the workspace member path, `/v1/organizations/workspaces/{workspace_id}/members/{user_id}`. There, `POST` updates the workspace member, `DELETE` deletes the workspace member and `GET` retrieves it. To see who is in the workspace, or to add someone, send `GET` or `POST` respectively to `/v1/organizations/workspaces/{workspace_id}/members`.

**The person should stay a member but be signed out.** Use Sign Out User, `POST /v1/organizations/users/{user_id}/sign_out`. Two consequences are worth weighing first:

- The sign-out is not confined to the organization. It ends the member's sign-in sessions and removes their trusted devices wherever they use Claude, so other organizations and individual plans are affected too.
- OAuth tokens issued to the member for this organization end as well. Apps such as Claude Code must then sign in again.

**The person should no longer belong to the organization.** Use Remove User, `DELETE /v1/organizations/users/{user_id}`, which removes a member from the organization. Sign Out User does not do this job, since it signs a member out of Claude everywhere while leaving them in the organization.